**Mock interview: reviewing a travel-quote agent**

*The candidate is shown a design on the Claude Messages API. Fare lookups are async tools, meaning that a call can remain open after Claude's turn. The design also has a wait tool, structured outputs, forced tool use and an advisor tool.*

**The app shows the first JSON response as the quote. Is that sound?**
No. Structured outputs are supported, but Claude can finish a turn while a lookup is still running, so that JSON may be interim. I would add a field to the schema stating whether the work has finished, or have the app consult its own record of running calls.

**The design forces tool use. Any concern?**
Two. Forcing is only possible where the model and the thinking setting permit it. Also, the forced choice can be the wait tool.

**Could we make a server tool async too?**
No. Server tools, the MCP connector and programmatic tool calling can appear alongside async tools within limits, but calls to them can't be async.

**When would the advisor tool cause a 400 error?**
It happens when the advisor's `model` lacks support for async tools and the request contains the wait tool, a running result (the call is still in progress) or a late result (one delivered later). This design declares the wait tool, so the condition applies from the start.

**The token count exceeds the team's hand estimate. Why might that be?**
Counting follows the same rules as a Messages request. It includes the wait tool, the text that the API adds to results, and any call that Claude still receives after a compaction summary. A hand estimate may have missed those.